**Q: To keep Claude Code hooks efficient, my plan is bash for the simple checks and the LLM-based kind for judgment calls. Sound right? Anything I'm missing?**

That split matches the first two of four optimization tips in the hook-development skill of the plugin-dev plugin. The full list is:

1. Use command hooks, which execute bash commands, for quick deterministic checks.
2. Use prompt hooks, which rely on LLM-driven decision making, for complex reasoning.
3. Cache validation results in temp files.
4. Minimize I/O in hot paths.

So the two items missing from your plan are caching validation results in temporary files and keeping input/output work low in hot paths. The skill places these four tips under its performance considerations for hooks.